Project analytics for an organization can be requested at two paths, and the Anthropic Go SDK (anthropic-sdk-go) has a separate beta method for each. Items of type `anthropic.BetaAnalyticsSessionProjectActivity` come from GET /v1/organizations/analytics/projects, reached with `client.Beta.Organization.Analytics.Projects.List`. Items of type `anthropic.BetaAnalyticsProjectActivity` come from GET /v1/organizations/analytics/apps/chat/projects, reached with `client.Beta.Organization.Analytics.Apps.Chat.Projects.List`.

```go
// client is the SDK client and ctx is a context.Context.
// projectQuery is an anthropic.BetaOrganizationAnalyticsProjectListParams value.
projects, err := client.Beta.Organization.Analytics.Projects.List(ctx, projectQuery)

// chatQuery is an anthropic.BetaOrganizationAnalyticsAppChatProjectListParams value.
chatProjects, err := client.Beta.Organization.Analytics.Apps.Chat.Projects.List(ctx, chatQuery)
```